**Code review: a WIF federation rule that trusts too much**

This change adds a federation rule for Workload Identity Federation (WIF), so GitHub Actions runs can obtain Claude API access tokens. The rule's `match` block is compared with the claims in GitHub's OIDC token, including `sub`, which encodes the repository and trigger. The submitted block:

```json
"match": {
  "subject_prefix": "repo:your-org/*",
  "audience": "https://api.anthropic.com"
}
```

**Blocking: the prefix is organization-wide.** `repo:your-org/*` on its own matches all repositories under `your-org`. Since nothing constrains `ref`, `pull_request` runs triggered from forks match too. Any person who can open a pull request on one of those repositories could walk away with a federated Anthropic token. Please reduce `match` to the narrowest scope that does the job.

**Name the repository.** Changing the prefix to `repo:your-org/your-repo:*` shuts out the organization's other repositories.

**Name the branch.** Put `"ref": "refs/heads/main"` in `claims`, or the release branch if that is the protected one you ship from. Feature branches and pull-request runs then stop matching.

**Name the owner.** Adding `"repository_owner": "your-org"` to `claims` is a defense-in-depth check that guards against edge cases in parsing `sub`.

Requested revision:

```json
"match": {
  "subject_prefix": "repo:your-org/your-repo:*",
  "audience": "https://api.anthropic.com",
  "claims": {
    "ref": "refs/heads/main",
    "repository_owner": "your-org"
  }
}
```

The trailing wildcard is warranted only if the rule has to cover several event types from this repository. If it needs only pushes to `main`, use the tighter `repo:your-org/your-repo:ref:refs/heads/main`.